Adam Ward, a field marketer at Anthropic, tells people starting with Claude Code to begin small by automating a task they already do manually. He adds a fallback for cases where that is not enough. In his August 24, 2026 article on his weekly personalized sales digest, he writes: "If the problem still feels too big, use Claude as a thought partner to break it into steps."